**The refused form `POST` in Claude Tag comes from a web page Claude opened, so we can't just tell it to use JSON. Any way around the Google credential block?**

There is one, under a condition. **Block requests that mint new credentials**, a setting on a connected Google Cloud identity, refuses a `POST` labeled as a form. If a web page that Claude opened sends the request, and Claude doesn't need the Google Cloud identity on the request's host, an admin can allow that host without a credential: remove it from the connection's **Allowed hosts** and add it as an allowed domain.

Weigh the risk first. On a shared host whose paths don't name your own bucket or project, this lets Claude send data to other Google customers' projects, and path patterns can't prevent it.